An investor newsletter tool caps its lookups, and its developer logs a warning whenever the cap is hit. The warning appears with the basic search setup. After she switches to a setup where Claude filters results with code, she sees a failed code run instead.

Both outcomes are how the `max_uses` limit of Claude's web search tool works in the Messages API, and the signal depends on the caller. If Claude calls web search directly more times than allowed, the `web_search_tool_result` is an error with the `max_uses_exceeded` error code. If Claude passes the limit while calling search from code execution, the code execution run ends with an error.

The second path comes from dynamic filtering, the code-based filtering on `web_search_20260209` and later, where `allowed_callers` defaults to `["code_execution_20260120"]`. Her logging should therefore watch for both kinds of failure.